Because an owner who typed /tax-prep has already said what they want, a discovery interview is ruled out. What Claude is instructed to do when no `--mode` argument was passed is smaller: name, in a single line, the mode inferred from the date, and give the owner a chance to change it. This instruction is Step 0, "Confirm the mode," of the tax-prep skill in Anthropic's small-business plugin.